**If I add someone to our Claude Team plan halfway through the month, do I wait until the next invoice to pay for them?**

No. On a Claude Team plan, adding a member or upgrading a seat partway through a billing period triggers a charge right away. The amount is prorated, so you pay only for the part of the period that remains. On monthly billing the remainder is the rest of the billing cycle, and on annual billing it is the rest of the subscription year. An upgrade, such as moving an existing Standard seat to a Premium seat, works the same way: your payment method is charged the prorated amount on the day you make the change.